**Q: My understanding is that Katana in Claude only makes orders from typed text like emails, so photos from the shop floor are out. Correct?**

No, photos are included. The Claude marketplace listing for Katana Cloud Inventory, inventory management software for product businesses, has a feature called "Turn paperwork into orders." It names three kinds of paperwork: photos of production sheets, order emails and supplier quotes. The listing says these become manufacturing, sales and purchase orders. A photographed production sheet is therefore the first input on the list, alongside the emails you had in mind and quotes from suppliers. This is the listing's own description of what Katana does when it is used from Claude.